**Which test results call for troubleshooting**

Two outcomes send you looking for the point where a request through a Claude Enterprise MCP tunnel failed. One is that the log of the stack's proxy, `mcp-proxy`, has no `request completed` line for the test tool call. The other is that the line exists but its `status`, the MCP server's response, is something other than `200` or `202`. A response logged before the member signed in to the connector is a different matter: at that stage, `401` is expected and needs no fix.